**`--plugin-dir` and `dev-mods/` as protected paths in Claude Code**

`--plugin-dir` loads a directory into Claude Code, and that directory becomes a protected path, so writes to it follow each permission mode's protected-path rule. The reason is that Claude Code reloads and runs a mod's code from the directory when a file changes. `~/.claude/dev-mods/`, where Claude saves the mods it writes for you, is protected as well. If `CLAUDE_CONFIG_DIR` points to another directory, the protected folder is `dev-mods/` inside that directory.